A log line that shows only `file_011CNha8iCJcU1wXNR6q4V8w` says little about which document it refers to. Turning that Files API ID into a filename and a byte count takes one awaited call in the Claude API TypeScript SDK, version 0.119.0 or later. The method is spelled `retrieveMetadata`:

```typescript
import Anthropic from "@anthropic-ai/sdk";

const client = new Anthropic();

const meta = await client.files.retrieveMetadata("file_011CNha8iCJcU1wXNR6q4V8w");
console.log(meta.filename, meta.size_bytes);
```

The output is the file's name followed by its size in bytes.